Some instructions belong to a user's account and apply in every organization that user is part of. On Claude Enterprise, those are encrypted with Anthropic's key even when an organization has a customer-managed encryption key (CMEK). Two places hold them: **Instructions for Claude** in Personal preferences, and **Global instructions** in Cowork. The distinction is easy to miss, since the organization's key does cover Cowork itself in Claude Desktop.